Nine headings organize adverse event content in a generated trial protocol. Two are definitions, for adverse events (AE) and serious adverse events (SAE). Two more cover how an adverse event is classified and the time period and frequency for event assessment and follow-up. Three concern reporting: AE reporting, SAE reporting, and reporting events to participants. The final pair are events of special interest and reporting of pregnancy. Together they are Section 8.3, Adverse Events and Serious Adverse Events, in the outline used by Anthropic's clinical-trial-protocol skill (anthropics/healthcare).